**`GET /changes/startPageToken` (Google Drive API v3)**

`GET /changes/startPageToken` returns the initial cursor for the changes feed, Google Drive's cursor-based log of every modification visible to the user. According to the endpoint reference in the google-drive plugin of `anthropics/claude-tag-plugins`, it accepts two parameters, `driveId` and `supportsAllDrives`. The request goes to the Drive v3 base URL and carries a bearer token in the `Authorization` header.

```
GET https://www.googleapis.com/drive/v3/changes/startPageToken
Authorization: Bearer ${GOOGLE_ACCESS_TOKEN}
```